**Automatic replies to `!` command output in Claude Code**

Run `! npm test` in Claude Code's shell mode, and when the results reach the transcript Claude explains the failures on its own, with no follow-up message needed. That convenience has a price equal to a normal prompt. If you only want Claude to have the output in context and not comment on it, you can turn the automatic reply off. The setting lives in `settings.json` and is named `respondToBashCommands`:

```json
{ "respondToBashCommands": false }
```